Priya runs operations at a small logistics firm whose staff have started using Claude. Her manager asked her to gather Anthropic's legal material in one place, and she has been saving search results into a spreadsheet, one link at a time, unsure whether she has missed anything.

The Claude Help Center at support.claude.com already groups this material in a collection called "Privacy and legal", which holds 23 articles. Its topics include Anthropic's privacy practices, the certifications that Anthropic has obtained, Business Associate Agreements (BAA), the Data Processing Addendum (DPA), updates to terms and policies, and the reporting of content or intellectual property concerns. Priya can open the collection at https://support.claude.com/en/collections/4078534-privacy-and-legal and work down the list, starting with "Where can I learn more about Anthropic's Privacy practices?" and "What Certifications has Anthropic obtained?".